**Q: If I flip off the Strict sandbox mode toggle so Claude can run my iOS app in the simulator, that only affects the project I have open, right?**

It doesn't stay with one project. Turning off the **Strict sandbox mode** toggle in the Claude desktop app changes your user settings, and those apply across all your projects.

The companion step can spread further. To let Claude Code Desktop build and run your app in the iOS Simulator (a public beta on macOS), you also remove `"allowUnsandboxedCommands": false` from the `sandbox` object in any user, project, or local settings file that still sets it. If you make that edit in `.claude/settings.json` and commit it, it applies to your teammates too. With strict sandbox mode off, Claude can also retry shell commands outside the sandbox.